**Checking the session period from the Claude Tag settings page**

A colleague asks Tomás, who looks after Claude in his university lab's Slack, how many idle days pass before a conversation with Claude is removed. He finds the number, but the button beside it does nothing for him.

What he found is the **Retention policy** row in **Organization settings > Claude Tag**. It shows Owners and Claude Tag admins the saved **Retention period for Claude Tag sessions**, an Enterprise plan setting that deletes inactive sessions. The row's **Edit** button links to the matching row in **Data and privacy**.

Tomás is a Claude Tag admin, so the button works only if his role also includes **Privacy**. With **Can view**, it opens the saved period. With **Can manage**, he can change the period. His role includes neither, so he can read the number on the row and go no further.